`maxConcurrentCalls` (Python: `max_concurrent_calls`; Go: `MaxConcurrentCalls`) tells `EnvironmentWorker` how many of a session's tool calls may run simultaneously in self-hosted Claude Managed Agents (beta). The default is 1, and `null` (Python: `None`; Go: `-1`) removes the cap. Above 1, calls from different session threads overlap, so your tools must be safe to call concurrently. A single thread's calls stay sequential unless the session has async tools. In that case only calls to the same built-in tool wait for each other, with `write` and `edit` treated as one tool.

```python
worker = EnvironmentWorker(
    client,
    environment_id=environment_id,
    environment_key=environment_key,
    max_concurrent_calls=4,
)
```